A new project coordinator was told her team had an AI colleague in Asana. She looked for a separate chat window and could not work out how to hand it anything.

An Asana AI Teammate has its own Asana account, just like any other colleague, according to Arnab Bose, Asana's Chief Product Officer, in his Q&A with Anthropic. The coordinator can put it to work in three ways: assign it a task, @mention it in a comment, or trigger it through a workflow rule. Bose said the experience is designed to feel like adding a team member who is "fully onboarded on Day 1." AI Teammates "don't generate and disappear"; they operate within the same project structure, permissions and workflows the team already uses.